A Node developer needs his app to start in development mode whenever Claude launches it, and he's tempted to drop his payment provider's API key in the same place. In the Code tab of the Claude Desktop app, a preview server's entry in `.claude/launch.json` accepts an `env` object, which adds environment variables as key-value pairs:

```json
{
  "name": "my-app",
  "runtimeExecutable": "npm",
  "runtimeArgs": ["run", "dev"],
  "port": 3000,
  "env": { "NODE_ENV": "development" }
}
```

This suits the mode flag well. The API key must stay out, though: `.claude/launch.json` is committed to the repository, so a secret written in `env` would be committed along with it. He keeps `env` to non-secret values such as `NODE_ENV` and supplies the key separately.